**Q: One nightly PHP job has to make Claude API calls for two different workspaces using the same key, which isn't scoped to either. Do I need two client objects?**

One client can handle it. When a key isn't scoped to one workspace, the Claude API PHP SDK lets you name the workspace on each `create()` call with `workspaceID:`:

```php
$message = $client->messages->create(
    model: 'claude-opus-5-6',
    maxTokens: 1024,
    messages: [['role' => 'user', 'content' => 'Hello']],
    workspaceID: 'wrkspc_...',
);
```

Pass the first workspace's ID on some calls and the second's on the others. If your client also has a middleware that sets the `anthropic-workspace-id` header for every request, the two approaches combine: a `workspaceID:` given on a call takes priority over the middleware's header.